Opening a new legal request, such as one for a non-disclosure agreement (NDA), can be done from a conversation with Claude. The order matters: the values are first confirmed with the user, and the workflow run is started afterward. The integration that makes this possible is the Chamelio connector, listed on the Claude marketplace.